**Reusing knowledge you already built in Chat**

Graham, a grant writer, spent months filling a project on claude.ai with funder guidelines and past proposals. He now drafts in Cowork, where Claude works on folders on his computer, and he has been pasting the same guidelines into every session.

He can link the claude.ai project into his Cowork project instead. A Cowork project is a bundle of local folders, instructions, links and memory kept on his computer, and its settings let him attach projects from Chat at any time. Once the link is made, Cowork sessions in that project can draw on the claude.ai project's knowledge. Linking doesn't merge the two. The claude.ai project stays where it is, in his Claude account.